# Comparison: Three Tools for Locating Content on a PDF Page

Plain text extraction tells you what a page says, and coordinate extraction tells you where it says it. The pdf skill in Anthropic's anthropics/skills repository shows coordinate extraction in three environments in its REFERENCE.md file.

| Tool | Environment | How it is called | Where the position is |
|---|---|---|---|
| `pdftotext` (poppler-utils) | Command line | `pdftotext -bbox-layout document.pdf output.xml` | XML with coordinates for each text element |
| pdfjs-dist (PDF.js) | JavaScript | `page.getTextContent()` | `item.transform[4]` (x), `item.transform[5]` (y) |
| pdfplumber | Python | `page.chars` | `x0`, `y0` on each character |

The command-line route writes bounding boxes, the rectangles that enclose pieces of text, into an XML file. REFERENCE.md describes this output as precise and calls bounding-box extraction "essential for structured data".

With pdfjs-dist, the unit is the text item. Besides the two transform entries, every item reports its `item.width` and `item.height`. The library can also locate annotations: `await page.getAnnotations()` returns objects whose `rect` holds coordinates, whose `subtype` holds the type and whose `contents` holds the content.

pdfplumber works character by character. Each entry of `page.chars` has a `text` value together with coordinates. The library can also go the other way, starting from a region and returning only the text inside it. The region is a tuple ordered left, top, right, bottom:

```python
bbox_text = page.within_bbox((100, 100, 400, 200)).extract_text()
```